To get back to the Claude page in the Google Cloud console after subscribing, visit `https://console.cloud.google.com/agent-platform/claude-platform`, pick the project and choose **Anthropic managed**. The first visit follows a different route through Google Cloud Marketplace. There you click **Subscribe** on the listing, finish the purchase, return to the same listing and use **Manage on Console**. The listing to look for is named **Claude Models on Google Cloud (Anthropic managed)**.